While testing a telehealth-style coaching app, Tomás notices that the random value his server saved before Zoom sign-in is still in the session after login succeeds. He wonders whether it should stay there.

It should be removed. The OAuth state-parameter page of the Zoom plugin, a partner-built Claude plugin in anthropics/knowledge-work-plugins, treats the `state` value, which protects against Cross-Site Request Forgery (CSRF), as one-time use. A state that remains in the session can be reused. The example callback therefore verifies the state, deletes it, and then proceeds with the token exchange:

```javascript
// Clean up state (one-time use)
delete req.session.oauthState;

// Proceed with token exchange
const tokens = await exchangeCodeForToken(code);
```

Tomás adds the `delete` line right after his comparison passes and before he trades the authorization code for tokens.